# Exercise set: predict the outcome of four Claude requests

Each request below asks for JSON outputs, the Claude API feature that makes a response follow a JSON schema. Decide what happens, then read the answer.

**1. A script posts directly to the Messages API with its schema in `output_format` and no beta header.**

The API answers with a 400 error. `output_format` is deprecated and is accepted only alongside the `structured-outputs-2025-11-13` beta header. The developer can add that header or move the schema to `output_config.format`.

**2. An app on the Anthropic Python SDK v1.0 passes `output_format=Invoice` to `stream()`, where `Invoice` is a Pydantic model, again without a header.**

This works as written. From v1.0 on, the Python SDK sends a Pydantic model given to `parse()` or `stream()` as `output_config`, so no beta header is involved. Had the app supplied a dictionary, as in `output_format={...}`, the SDK would have raised a `TypeError`; dictionaries go through `output_config`.

**3. A study-guide generator sets `output_config.format` and enables citations.**

Another 400 error, for a different cause. Citations depend on citation blocks interleaved with text, an arrangement at odds with strict JSON schema constraints.

**4. A price-comparison tool sets `output_config.format` and gives Claude web search.**

The request succeeds. It is tempting to expect the failure from exercise 3, but web search doesn't trigger it. The limitation shows in the result instead: the JSON carries no citations, so code expecting them will find none.